**Why the HTTP method does not predict the IAM action**

Each API route on Claude Platform on AWS is authorized by an AWS IAM action in the `aws-external-anthropic` namespace. At the top level of a resource, method and action line up neatly. Posting to `/v1/environments`, `/v1/vaults` or `/v1/memory_stores` needs `CreateEnvironment`, `CreateVault` or `CreateMemoryStore`, and a `GET` on the same collections needs `ListEnvironments`, `ListVaults` or `ListMemoryStores`.

`POST` already carries more than one meaning a level down. Sent to `/{id}`, it is an update (`UpdateEnvironment`, `UpdateVault`, `UpdateMemoryStore`). Sent to `/{id}/archive`, it archives (`ArchiveEnvironment`, `ArchiveVault`, `ArchiveMemoryStore`). Hard deletion is a separate call, `DELETE` on `/{id}`, under `DeleteEnvironment`, `DeleteVault` or `DeleteMemoryStore`.

Deeper routes break the correspondence in three ways.

*A `DELETE` that is an update.* Removing one memory with `DELETE /v1/memory_stores/{id}/memories/{id}` requires `UpdateMemoryStore`. Removing a vault credential requires `UpdateVault`, since credentials have no actions of their own.

*A `POST` that creates without a Create action.* Adding a memory at `POST /v1/memory_stores/{id}/memories`, changing one at `POST /v1/memory_stores/{id}/memories/{id}` and redacting a version at `POST /v1/memory_stores/{id}/memory_versions/{id}/redact` all map to `UpdateMemoryStore`. Denying `Create*` therefore still permits new memories, and denying `Delete*` stops neither memory deletion nor redaction. Creating, updating and archiving a credential likewise map to `UpdateVault`, while reading one maps to `GetVault`, which never returns the write-only secret fields.

*A `GET` outside the Get actions.* `GetEnvironment` covers `GET /v1/environments/{id}` and its `/work`, `/work/{work_id}` and `/work/stats` routes. `GET /v1/environments/{id}/work/poll` belongs instead to `ProcessEnvironmentWork`, together with `POST /v1/environments/{id}/work/{work_id}` and its `/ack`, `/heartbeat` and `/stop` routes.